**Decision guide: whether Anthropic's browser use tool fits an agent**

Four questions help a developer judge whether `browser_toolset_20260801`, Anthropic's browser use tool, suits a project.

**Which account type is in use?** Anthropic's changelog lists the tool under the API account type. It is a client toolset through which an agent reads a browser and takes actions in it.

**Does the agent only need the web?** Anthropic states the tool's benefit with this condition attached. When the web is all the agent needs, `browser_toolset_20260801` lets it read the page itself instead of working from pictures of an entire desktop.

**Can the application host a browser?** The toolset operates in a browser hosted by the developer's application. Anthropic doesn't run the browser actions, and as a result the browser remains in the developer's environment.

**Which capabilities does the task call for?** Screenshot-and-click control is the foundation. Beyond it, the toolset supplies element references, form input, tab management, download reporting and file upload. Of these five additions, file upload is the one described as opt-in, so an agent that has to upload a file depends on the developer opting in.

As an example, take an agent that fills in a web form, moves between two tabs and downloads a file. The task stays on the web, and form input, tab management and download reporting each match one of its steps. The developer's application would host the browser in which those steps happen.